The cross-cutting checklist in k12-check-for-understanding, a skill in Anthropic's k12-teacher-skills repository for building 1–3 item formative math checks, has an entry on rigor and grade fit. The rigor labeled on an item must match the standard, and the item's format must follow the rigor table. Numbers and representations must respect both the grade's range and the constraints of the confirmed learning component, which is the single idea within the standard that the teacher approved as the focus.